Anthropic's Enterprise AI Transformation Guide describes AI pilot use cases for legal, marketing and customer support teams. Legal departments automate contract review, draft standard documents and synthesize research from multiple sources. Marketing organizations use AI for content creation, campaign optimization and cross-channel performance analysis. Customer support teams deploy intelligent chatbots while building AI-enhanced product features.